# Handover note for the next maintainer of our Go thread reader

You are taking over the Go service that reads individual session threads in Claude Managed Agents, which is in beta. A session thread is where one agent of a multiagent session works, and each has a stream at `/v1/sessions/{session_id}/threads/{thread_id}/stream`. Four things are easy to break.

Field names come first. The API's `session_thread_id`, `agent_name` and `stop_reason` are `SessionThreadID`, `AgentName` and `StopReason` in Go, and C# matches. A Java colleague will say `sessionThreadId` and a PHP colleague `sessionThreadID`; both use `agentName` and `stopReason`.

Next, do not relabel the incoming task as "sent". The names `agent.thread_message_sent` and `agent.thread_message_received` take the viewpoint of the thread whose stream you are on. We read child threads, so a task delegated by the primary thread's agent reaches us as `agent.thread_message_received`.

Third, some of our threads belong to a workflow run, in which the server executes a program that the primary thread's agent wrote. On those threads the first received message is the prompt that the workflow composed. It exists on that thread's stream only. `FromSessionThreadID` contains the primary thread's ID, and the API does not set `FromAgentName`. We display the prompt and never parse it, since the API makes no guarantee about its text.

Last, keep the startup order. We connect to the stream, list the thread's events second, and ignore streamed events whose `ID` was in the list. The stream never replays earlier events, so the list supplies the past and the open connection covers what follows. Expect an empty list when a run's thread has only just produced `session.thread_created`: the server writes its first event after that point.